Sorting voicemail transcripts into "sales", "repairs" or "billing" takes little reasoning, so a bike-shop chain switched reasoning off on Claude Opus 5 to keep tokens down. On Claude Fable 5.2, each request fails, and lowering the effort setting doesn't help.

The request contains `thinking: {type: "disabled"}`. Claude Opus 5 accepts that setting at an effort level of `high` or lower. Claude Fable 5.2 always runs adaptive thinking, in which the model determines when and how much to think, and it returns a 400 error for the disabled setting at any effort level.

The developer deletes the field. To control token spend, she picks a lower effort level, since the effort parameter governs how deeply the model thinks. Claude Fable 5.2 supports all five levels and defaults to `high`. Manual extended thinking with `budget_tokens` is no substitute, because it returns a 400 error too.